A beekeeping supply shop answers customer questions with Claude through the Anthropic Python SDK. One call, the monthly hive-care guide, needs an extra step around it, so the developer has been building a whole second client for that call.

The SDK has a lighter option. Middleware is code that runs before a request is sent and after its response arrives, and `with_middleware()` adds some for a single call while the original client stays unchanged:

```python
guide = client.with_middleware(extra_step).messages.create(
    model="claude-opus-5-6",
    max_tokens=1024,
    messages=[{"role": "user", "content": "Write April's hive-care guide."}],
)
```

Here `extra_step` stands for the shop's own middleware function. The method returns a copy of the client. In that copy, the middleware registered on `client` comes first and `extra_step` comes last. Do not close the copy, because it uses the same HTTP client as the original.